**Q: Claude Fable 5.2 input costs double Claude Opus 5.6, so I assume its prompt cache reads cost double too?**

They come out equal. A prompt cache read is billed as a percentage of the model's base input price, and that percentage depends on the model. Claude Fable 5.2 reads cost 2.5% of $8, which is $0.20 per million tokens. Claude Opus 5.6 reads cost 5% of $4, also $0.20.

The rates by model:

- **2.5%:** Claude Fable 5.2 and Claude Fable 5.1
- **5%:** Claude Opus 5.6, Claude Opus 5.5, Claude Sonnet 5.6 and Claude Sonnet 5.5
- **10% (the standard rate):** Claude Haiku 5.5

Since no one figure fits every Claude model, store the rate per model in any cost estimate.